**Where is Computer use, and can IT block it?**

*"I don't see Computer use in our Claude Team settings. Also, can we lock it down on company-managed machines?"*

**Computer use** is a beta setting in Organization settings > Capabilities that lets Claude use a user's computer through Claude Desktop. It is off by default and rolling out to organizations gradually, which may be why it hasn't appeared for you yet.

For managed computers, IT can set a device policy for Claude Desktop in your device management (MDM) tool. That policy can turn off computer use, and it can also disable local MCP servers and desktop extensions. It is configured in the MDM tool rather than in Claude's Organization settings.